# Post-incident notes: a Compliance API chat export that never started

**Symptom.** A new export job for a Claude Enterprise organization failed on its first call to `GET /v1/compliance/apps/chats` with 403 Forbidden.

**Cause.** The job reused an Admin API key (`sk-ant-admin01-...`). The chat, file, project and attachment endpoints of the Compliance API refuse Admin API keys. The scopes they check are granted only on Compliance Access Keys, which begin with `sk-ant-api01-...` and are created in claude.ai.

**Fix.** The team provisioned a Compliance Access Key with `read:compliance_user_data`, the scope that covers retrieval. They did not add `delete:compliance_user_data`, because only the delete endpoints require it in addition, and this job deletes nothing.

**Second finding.** The job also began by calling List organization users to gather IDs. User IDs matter only when the chat list is filtered to specific people; an organization-wide listing has no prerequisite, and the remaining content endpoints accept resource IDs directly. The step was removed in favor of the recommended export pattern, which leaves off `user_ids[]` and sorts by update time:

```bash
curl --fail-with-body -sS -G \
  "https://api.anthropic.com/v1/compliance/apps/chats" \
  -H "x-api-key: $ANTHROPIC_COMPLIANCE_ACCESS_KEY" \
  -H "anthropic-version: 2026-10-21" \
  --data-urlencode "order_by=updated_at" \
  --data-urlencode "updated_at.gte=2025-06-01T00:00:00Z" \
  --data-urlencode "limit=100"
```

This request covers every chat the key covers. A single paginated loop over it collects new chats, chats that gained messages and chats deleted in claude.ai, for all users.

**Follow-up.** Results arrive oldest first by the `order_by` field, and `id` breaks ties. The job now sends each response's `last_id` as `after_id` to advance toward newer chats, and it stores the final page's `last_id` so that the next run resumes there.